The configuration file at Sofia's bakery-supply shop calls its shipping key `shipping-key.v2`, and she planned to reuse that label when storing the key for her order-tracking agent.

That name doesn't fit an `environment_variable` vault credential, the kind of credential whose secret is substituted into an agent's outbound requests. On the Claude API's beta endpoint `POST /v1/vaults/{vault_id}/credentials`, `secret_name` is the name of the environment variable. It must be 1 to 255 characters long and match `^[A-Z_][A-Z0-9_]*$`: uppercase letters, digits and underscores, with no digit in first position. Lowercase letters, hyphens and dots are all out, and so is `2ND_KEY`.

```json
{
  "auth": {
    "type": "environment_variable",
    "secret_name": "SHIPPING_KEY_V2",
    "secret_value": "THE_KEY",
    "networking": {"type": "limited", "allowed_hosts": ["api.example.com"]}
  }
}
```

`secret_name` is immutable after creation, so Sofia settles on the name before sending the request.